**Recognizing a compliance block from Claude Tag's messages**

In a Claude organization with a restricted compliance configuration such as Zero Data Retention (ZDR), Claude Tag isn't available, and its messages say so. Various Claude Tag actions produce messages whose closing words are "not available for organizations with restricted compliance settings." Someone who mentions `@Claude` in a Slack channel receives this specific reply: "Claude isn't available for organizations with restricted compliance settings."